**The advisor tool with async tools**

The advisor tool is supported with async tools in the Claude Messages API, with a condition on the advisor's `model`. That model must support async tools if the request has any of these: the wait tool (which Claude calls to wait on running calls), a running result (sent while a call is still running), or a late result (sent later for an earlier call). If the condition isn't met, the request returns a 400 error.